**Finding out what you missed in Slack**

Someone returning to Slack usually wants one of three things: a quick recap of a conversation right now, a summary of open threads delivered each morning, or a list of the items waiting on them. All three belong to the catch-up use case of Claude Tag, which produces summaries of Slack channels and threads whenever you ask @Claude for them.